Staff scripts and paying-customer traffic share one account at a company that builds software for commercial greenhouses and calls Claude through Amazon Bedrock. An engineer preparing to offer Enterprise Frontier Safeguards (EFS) to growers wants to know what to split and how many pieces to make.

The general EFS rule is to serve end customers (your own customers, here the growers) from an external organization kept apart from the internal one. On Amazon Bedrock, a separate account takes the place of that organization. One is enough: promptable and non-promptable offerings can share it. The engineer sets up a single additional account and points both the crop-advice chat (promptable) and the sensor-alert labeler (non-promptable) at it. For the labeler, a non-promptable offering on a cloud platform, the company should ask its account team which requirements apply before creating any user profiles.